Looking through logs from early 2026, Farah, an administrator, sees her company's assistant asking a calendar server for its menu of tools on every new connection. The menu has been identical since the server was built.

The client was being careful under the Model Context Protocol (MCP) rules of that time. As SEP-2567 (created 2026-03-11, Final) explains, `tools/list`, the request that returns a server's tools, could depend on the session. A database server might reveal `query` only after `connect_database` was called. A client could not assume that a result from one session held in the next, so each new session re-fetched every list endpoint, even in the common case of a tool set fixed at build time.

SEP-2567 removes sessions and makes list endpoints session-independent, so a client can cache lists across what used to be session boundaries.